**Finding out which task a Claude Code hook is handling**

A handler for the `TaskCreated` or `TaskCompleted` event in Claude Code gets task details on top of the common input fields. To identify the task, it reads `task_id`. For the title, such as "Implement user authentication", it reads `task_subject`. The longer explanation of the work is in `task_description`, and the name of the teammate who is creating or completing the task is in `teammate_name`. Scripts should allow for those last two being missing, since both are optional.